Frustrated by a failing chart, a marketing analyst used crude language in an issue about the claude-tag-data-viz plugin. A private message from the project's leaders arrived soon after, and he wants to understand what it means.

This matches Correction, level 1 of the four Community Impact Guidelines in the Code of Conduct for anthropics/claude-tag-plugins. Community leaders use those guidelines to determine consequences for violations. Correction covers the use of inappropriate language or other behavior deemed unprofessional or unwelcome in the community. The consequence is a private, written warning from community leaders that provides clarity about the nature of the violation and explains why the behavior was inappropriate. Although the warning itself is private, a public apology may be requested. The analyst should find in the message what he did wrong and why it was out of place, and possibly a request to apologize publicly.